Keyword matching has failed a property manager. Tenants describe repair problems in a hundred different ways, and his list of trigger words misses many of them. He needs the message to be read and a category returned that code can use.

The email-agent demo in anthropics/claude-agent-sdk-demos (Claude Agent SDK, TypeScript) handles such cases inside a listener, a script that runs on an email event. Its handler calls `context.callAgent<T>(options)`, which sends Claude a prompt for complex analysis and returns a structured response described by a JSON Schema:

```typescript
const result = await context.callAgent<ResultType>({
  prompt: "Your prompt here with email content",
  schema: {
    type: "object",
    properties: {
      field: { type: "string" }
    },
    required: ["field"]
  },
  model: "haiku"
});
```

The manager puts the tenant's email text into `prompt` and renames `field` to his category. The `model` option accepts `"haiku"`, `"sonnet"` or `"opus"`.